A request to Claude Haiku 4.5 with a 20,000-token thinking budget and `max_tokens` of 10,000 normally fails with a 400 error. The relationship between those two numbers becomes acceptable when Claude thinks between tool calls, because the budget is then shared by all the thinking blocks in a single assistant turn. Even so, it can't go past the model's context window. This behavior is interleaving, turned on for the deprecated extended thinking setting by the `interleaved-thinking-2025-05-14` beta, and the budget field is `budget_tokens`.